Omar has inherited an internal tool at a logistics company. The previous maintainer left few notes, and Omar isn't certain how the project is bundled or which runtime version it expects. His manager wants formatted notes added to the shipment screen, and generic tutorials assume a setup that may not be his.

The CKEditor plugin for Claude is built to work from the project as it stands. Its listing in the Claude plugin marketplace says it knows how to detect an existing project setup, specifically the Node version, the bundler and the framework, and that it tailors its integration steps for CKEditor 5, a rich-text editor, accordingly. For Omar, that means the steps are fitted to the tool he inherited rather than to an assumed one. He asks Claude to add CKEditor 5 to the project, and the plugin guides the process.